**Q: Since migrating to Claude Opus 5.6, my handler sometimes crashes while looking for the tool call in the response. It never did when the call was forced. Is this an API bug?**

This is expected behavior. Claude Opus 5.6 rejects the forcing `tool_choice` types `any` and `tool`, and the replacement type, `auto`, carries no guarantee that a tool gets called. A Messages API response can therefore arrive with no `tool_use` block, even when the prompt names the tool, and your handler must cope with that case.

Strict tools (those marked `strict: true`) add two more jobs. Your code has to handle output that fails your schema, and you should remove nonstandard schema keywords from the tool schemas.